Once a Claude Managed Agent and an environment both exist, PHP code puts them to work by opening a session. The call identifies the agent by ID and version, supplies the environment under the argument name `environmentID`, and returns an object whose `id` identifies the session. The PHP SDK method is `sessions->create()` on the beta client.

```php
$agentRef = ['type' => 'agent', 'id' => $agent->id, 'version' => $agent->version];
$session = $client->beta->sessions->create(
    agent: $agentRef,
    environmentID: $environment->id,
    asyncTools: ['type' => 'enabled'],
    title: 'Quickstart session',
);
$sessionId = $session->id;
```